# Questions about requests after leaving Amazon Bedrock for Claude Platform on AWS

Claude Platform on AWS is the Claude API operated by Anthropic and accessed with AWS credentials. These answers are for developers who build HTTP requests themselves and come from either Bedrock integration, `bedrock-mantle` or `bedrock-runtime`.

**Can I keep signing with SigV4?**
Yes, SigV4 is still supported. The signing context is different, though: the service name is `aws-external-anthropic`, where `bedrock-mantle` signs as `bedrock-mantle` and `bedrock-runtime` signs as `bedrock`. IAM actions use the same `aws-external-anthropic` namespace, with two STS actions in addition.

**What if I authenticate with an API key?**
Replace the Amazon Bedrock API key with a new Claude Platform on AWS API key, and obtain the IAM permissions to use it.

**Where do requests go?**
Send them to `aws-external-anthropic.{region}.api.aws`, using Claude API paths of the form `/v1/{endpoint}`. Code from `bedrock-mantle` previously called `/anthropic/v1/messages` on `bedrock-mantle.{region}.api.aws`. Code from `bedrock-runtime` called Converse or InvokeModel on `bedrock-runtime.{region}.amazonaws.com`.

**Is there a header my Bedrock code lacks?**
Yes. `anthropic-workspace-id` is mandatory on inference and resource requests. It has no role on either Bedrock integration, so every migration adds it.

**What else belongs on my review list?**
Beyond signing context, base URL and request headers, look at the API format, model IDs, SDK client and package, streaming format and region availability. How far each one changes depends on which Bedrock integration you start from.